**Code review: a browser toolset definition**

A pull request adds the Claude API's browser use tool to an agent that signs in to a supplier portal and reads order pages. The proposed `tools` entry is:

```json
{
  "type": "browser_toolset_20260801",
  "name": "browser",
  "configs": {
    "javascript_exec": {"enabled": true},
    "read_network": {"enabled": true}
  }
}
```

**Remove `name`.** The browser toolset is declared without one. The type string identifies it, and no beta header has to accompany the request.

**Take out `javascript_exec`.** This member tool runs with the full privileges of the page. It belongs only in browser sessions that hold no credentials, and this agent's session is signed in to the portal.

**Justify or drop `read_network`.** Four members start disabled: `javascript_exec`, `file_upload`, `read_console` and `read_network`. The `configs` map is the correct way to enable one, but two conditions must both hold. The executor, meaning the application code that performs Claude's calls, has to implement the member, and the task has to need it. This executor has no handler for `read_network`, and reading order pages doesn't call for it.

After these changes the entry is:

```json
{"type": "browser_toolset_20260801"}
```

**Reconsider the hand-written loop.** The project is in TypeScript, and the pull request dispatches every call manually. For TypeScript and Python, the recommended place to start is the SDK's browser toolset class (beta), which the tool runner can drive.